# Troubleshooting: Comments in an MCP Group Charter File

**Applies to:** charter files for Model Context Protocol (MCP) working groups and interest groups in the `modelcontextprotocol/modelcontextprotocol` repository. A charter is an MDX file that begins as a copy of `.github/CHARTER_TEMPLATE.mdx`, with the placeholders replaced. The template carries guidance for authors in comments written as `{/* */}`, and mishandling those comments produces two different problems.

## Symptom 1: the MDX build breaks

**Cause.** The charter contains an HTML comment, for example because an author rewrote a guidance comment in HTML syntax. HTML comments break the MDX build.

```mdx
<!-- an illustrative note in HTML syntax -->
```

**Fix.** Remove the HTML comment, or restore the guidance comment to the form it has in the template.

## Symptom 2: a comment is mangled after formatting

**Cause.** A `{/* */}` comment runs across more than one line. The `npm run format` command corrupts such a comment.

```mdx
{/* an illustrative note
    that continues on a second line */}
```

**Fix.** Delete the comment, or put back the template's original text and layout.

## Prevention

Two treatments of a `{/* */}` guidance comment are safe: delete it, or leave it exactly as written in the template. Converting it to HTML syntax leads to the first symptom, and wrapping it over several lines leads to the second.

After correcting the charter file, run `npm run prep` and then push.